**Newest messages first, and biggest page size?**

*Local session messages endpoint, Claude Compliance API. Need sort order and limits.*

For `GET /v1/compliance/apps/sessions/local/{session_id}/messages` (sessions on users' machines, Claude Enterprise only), the default order is oldest first, and `order=desc` reverses it. `limit` defaults to 100 and tops out at 1,000. Pagination uses `page` and `next_page`: send each response's `next_page` value as `page` on the following request.

Base your loop's exit on `next_page`, never on the message count. A response that reaches its size limit ends the page early, so you can receive fewer than `limit` messages while more remain. Continue until `next_page` is `null`. On a very large session, a descending read can return a 400 saying the page is too large; read that session oldest first from its first page.